**Reading a session-creation call argument by argument (Python SDK)**

This call starts a Claude Managed Agents session (beta, header `managed-agents-2026-04-01`) that needs a CSV file inside a self-hosted sandbox:

```python
session = client.beta.sessions.create(
    agent=agent.id,
    environment_id=environment.id,
    metadata={"input_file": "s3://my-bucket/data.csv"},
)
```

`agent=agent.id` names the agent that the session runs, and `environment_id=environment.id` names the self-hosted environment. The third argument is the one that concerns files.

`metadata={"input_file": "s3://my-bucket/data.csv"}` stores an S3 location on the session at the moment it is created. The call saves the reference only. It tells your own infrastructure which file this session needs, and your launch code acts on it later. A commit SHA works as a reference in the same way when the session needs a specific revision of code. C# and Go developers write the field as `Metadata`.

**Who reads the value.** In the sandbox-per-session pattern, a spawn script or `--on-work` handler launches each sandbox after a work item is claimed from the environment's queue. That launch code pulls the session ID out of the work item, requests `GET /v1/sessions/{session_id}`, and finds `input_file` in the `metadata` of the response. With `s3://my-bucket/data.csv` in hand, it can stage the file.

**What authorizes the call.** The Claude API accepts more than one kind of credential for creating a session. An access token obtained through Workload Identity Federation is one, and an API key is another. Don't forward an API key into the sandbox, because the agent's commands can read the worker's environment variables.